Cancel first, upgrade second: that order is required for some people moving to the Claude Team plan. They end the existing subscription in their Apple ID settings, then begin the Team upgrade, and they turn to Apple directly if they want a refund for the old subscription. The group concerned is anyone who signed up for Claude Pro, Max or Ultra through the Apple App Store, since the in-place upgrade to Team isn't available to them.